**Q: My Rivet-based Zoom Team Chat bot runs, but no callbacks ever arrive. A colleague thinks the port in our Marketplace settings could be to blame. Could something that small do it?**

Yes, it could. The rivet-sdk skill in the partner-built Zoom plugin (anthropics/knowledge-work-plugins) lists two risks for its Team Chat standup bot scenario, and this is one of them: a wrong port in the Marketplace event subscription prevents callbacks.

The other listed risk is misaligned scopes, which cause endpoint failures. The two have different symptoms. Missing callbacks point toward the port in the event subscription, while failing endpoint calls point toward the scopes. In this scenario the bot uses `ChatbotClient` and `TeamChatClient`.